**Is the issuer `name` in self-hosted Claude Managed Agents SSO just cosmetic?**

No, it does two jobs. On a self-hosted Claude Managed Agents server, `auth.issuers` is the list of OpenID Connect issuers whose tokens the server accepts, and `name` is a required field of each entry, with no default.

Its first job is labeling: log lines use it to refer to that issuer. Its second job reaches past the logs, because the server records the name as part of the creator of each resource. A value such as `corporate-sso` therefore appears both in your logs and in the creator information that the server stores. The issuer's address goes in a separate required field, `issuer_url`.